**Our three-host Docker Compose MCP tunnel (Claude Enterprise) lost its CA and setup made another. I'm logged in to the third host, which has an older OpenSSL. Good enough to start?**

It's the wrong machine and the wrong version. Switching an install to a certificate authority (CA) that setup added requires OpenSSL 3, and on Docker Compose you carry it out on the first host. Hosts you added later get a copy of the new certificate afterward. For a Helm install, the switch is made in the cluster.

Docker Compose commands run in the install's deployment directory. If your tunnel is a research preview tunnel in claude.ai, it must be on release 3.0.0 or later for this procedure to apply.